# The life of a `/web-setup` token in Claude Code

Claude Code cloud sessions run on cloud infrastructure and need credentials to reach GitHub. The `/web-setup` command in the Claude Code CLI supplies them by reusing the token that the GitHub CLI (`gh`) already holds.

**Handover.** The token leaves your machine when you confirm the `/web-setup` prompt. Claude Code sends it to Anthropic, where it is stored encrypted with your claude.ai account. If you connected GitHub in the browser earlier, the command warns you that continuing replaces that connection for your cloud sessions. If `gh` is missing or unauthenticated, Claude Code opens the browser onboarding flow instead.

**Use.** Cloud sessions rely on the token for GitHub access until it expires or you remove it. A cloud session that you start yourself can reach any repository the token can reach, and the Claude GitHub App isn't needed.

**Removal.** Disconnecting GitHub at claude.ai/customize/connectors takes the token out of your Claude account. That action deletes whichever GitHub credentials your cloud sessions use, from the browser or from `/web-setup`, and the sessions have no GitHub access until you connect again. Nothing changes on GitHub's side: the token is still valid and your local `gh` is still signed in.

**Revocation.** The token itself becomes invalid when you revoke it on GitHub. For a `gh` login made through the browser, the token belongs to the **GitHub CLI** entry under **Settings > Applications > Authorized OAuth Apps**. Revoking that entry has a wider effect than disconnecting, because it also signs the GitHub CLI out on your machines. Cloud sessions stay without GitHub access until you run `gh auth login` and then `/web-setup` again.